**I'm new to memory stores in the Claude API. What is a "memory", exactly, and do I refer to it by its file path?**

A memory is a text document that sits at a path inside a memory store. In the beta Claude API it is represented by the `BetaManagedAgentsMemory` object.

The path tells you where the document lives, but you retrieve, update or delete a memory by passing its ID, which looks like `mem_...`. That ID is stable: if the memory's path changes, the ID stays the same. Code that saved a memory's ID can therefore keep using it after a rename. An update, for example, goes to `POST /v1/memory_stores/{memory_store_id}/memories/{memory_id}`.